**List Work Items on Claude Platform on AWS**

List Work Items (beta) on Claude Platform on AWS is served from `aws-external-anthropic.$AWS_REGION.api.aws` and uses AWS credentials instead of the environment key. The curl request is signed with `--aws-sigv4`, passes the access key pair through `--user`, and adds the `x-amz-security-token` and `anthropic-workspace-id` headers alongside the version and beta headers.

```bash
curl https://aws-external-anthropic.$AWS_REGION.api.aws/v1/environments/$ENVIRONMENT_ID/work \
    -H 'anthropic-version: 2026-10-21' \
    -H 'anthropic-beta: managed-agents-2026-04-01' \
    --aws-sigv4 "aws:amz:$AWS_REGION:aws-external-anthropic" \
    --user "$AWS_ACCESS_KEY_ID:$AWS_SECRET_ACCESS_KEY" \
    -H "x-amz-security-token: $AWS_SESSION_TOKEN" \
    -H "anthropic-workspace-id: $ANTHROPIC_AWS_WORKSPACE_ID"
```